Thinking blocks from Claude Fable 5 and Claude Mythos 5 came with a handling rule at the models' launch on June 9, 2026. In a multi-turn conversation that stays on the same model, the application was to pass the blocks back unchanged. The two models never returned the raw chain of thought, and `thinking.display` defaulted to `"omitted"`, with `display: "summarized"` available for readable summaries.